Checking Slack and HubSpot one at a time leaves the owner to notice whether a chat message relates to a stalled deal. Drawing such connections across tools is what gives a combined brief an advantage over separate lookups, in the view of Anthropic's business-pulse skill, part of the small-business plugin. When a Slack message ties to a HubSpot deal that has stalled, business-pulse has Claude put the connection in the section of the one-page pulse titled #1 Priority.